**A committed allow rule blocks the session**

Tired of approving file changes, Caleb committed a settings file to his game studio's repository that allows all edits:

```json
{
  "permissions": {
    "allow": ["Edit", "Write"]
  }
}
```

Sessions on the studio's servers now refuse to launch. In Claude Code self-hosted environments (public beta on Team and Enterprise plans), a bare `"Edit"`, `"Write"` or `"NotebookEdit"` entry doesn't belong in a repository-committed `permissions.allow`. It matches the tool regardless of path, which grants writes anywhere on the host rather than only in the workspace.

The runner, the process that executes the sessions, has a write-scope confine guard that flags such a session. When the runner is started with `--confine-repo-settings enforce`, it refuses to spawn the session instead of logging and continuing. Caleb removes the bare entries and commits a workspace-scoped rule such as `"Edit(/**)"`.